# Claude and the Human On-Call: Who Does What in the On-Call Kit

The On-Call Kit (anthropics/oncall-kit, Apache-2.0, copyright 2026 Anthropic PBC) puts Claude in a Slack incident channel to investigate alerts, post a first-pass diagnosis with a link behind each claim, watch the fix land and record the lessons. It is a reference implementation, not maintained and not accepting contributions. Its `CLAUDE.md` fixes a non-negotiable split: gathering evidence, proposing, verifying and communicating belong to Claude, while humans decide what to mitigate and when.

| Stage | Claude's part | The human or existing system's part |
|---|---|---|
| Detection | Watches alert channels, triages and correlates; never acts as detector | Existing alerting stays primary; page-worthy alerts page humans directly |
| New service with no alerts | Drafts conservative starter rules | A human installs them before launch |
| Incident record | Reads open records | A human always opens it |
| Mitigation | Proposes a fix | A human cross-examines and chooses |
| Deployment | Writes the plan | A human, or gated automation, deploys |
| Verification | Polls affected metrics until baseline and posts confirmation | Receives the confirmation |
| Closure | Appends what was learned | A human always closes |

Correlation matters at the detection stage because, as the kit's README puts it, "five alerts are often one incident."

Feature flags show the boundary most sharply. For teams that use them, Claude may hand over a canary ramp plan that is ready to execute, listing which flag, what percentage steps, how long to hold at each one and which single metric aborts the ramp. Writing the plan is the limit of the kit's role, since it never touches a flag. The human deploys or approves a gated action.